# Troubleshooting Claude Science on your own machines (Team and Enterprise members)

**The command to turn off the sandbox stops with "Your admin doesn't allow".**
An Owner has added `"remoteTools": { "allowWithoutSandbox": false }` to your organization's Claude Code managed settings. The sandbox restricts which files and sites code can reach on a machine connected with remote control. Keep it on, or ask an Owner.

**Code won't run on my computer or SSH server when I write from a browser or phone.**
In an organization with customer-managed encryption keys (CMEK), this is expected. Send the message from the Claude desktop app on your computer. If it still fails, ask an Owner whether these machines are allowed, and whether the key covers only some workspaces, because such a key excludes them.

**I can't select Add compute.**
There is a workaround for CMEK organizations that have **Chat and Cowork unified** on and are not HIPAA organizations. Open the **Code** tab in the desktop app, add an SSH connection, and start a session on it. Then begin a new chat and ask Claude to use that machine over SSH.

**Code in the virtual machine can't find the file I attached.**
HIPAA organizations block this: code in the virtual machine on your Mac or Windows PC has no access to chat attachments. Select **+** in the message box, choose **Add folder**, and add your data that way. Keep protected health information (PHI) out, since Claude Science is not HIPAA eligible.

**Claude won't put a file from my machine into the chat.**
This is the matching HIPAA limit. Claude cannot add files from members' computers or SSH machines to the chat.